**A contractor is leaving, and I want to cut her off from one workspace on Claude Platform on AWS. I can't find a way to remove a workspace member. What am I missing?**

That function isn't offered on Claude Platform on AWS: you can neither add users to individual workspaces nor remove them. Access to a workspace is governed by AWS IAM policies written against the workspace's ARN, so change the policy that grants her access. The ARN has this form:

```text
arn:aws:aws-external-anthropic:{region}:{account-id}:workspace/{workspace-id}
```

IAM handles the organization level as well. To manage who belongs to the organization, use AWS IAM in place of the Admin API. Parts of the Admin API are not currently available on this platform, so don't assume that an admin call from the first-party Claude API has a counterpart here.